**New to Claude in PHP. Looping over the runner, how can I tell whether a reply asked for a tool, and what do I do if it didn't?**

Walk through `$message->content` and test each block's class. In the PHP SDK's tool runner (beta), a tool call is a `BetaToolUseBlock`:

```php
foreach ($runner as $message) {
    $toolResults = [];
    foreach ($message->content as $block) {
        if ($block instanceof \Anthropic\Beta\Messages\BetaToolUseBlock) {
            $toolResults[] = [
                'type' => 'tool_result',
                'tool_use_id' => $block->id,
                'content' => $searchDocuments->run($block->input),
            ];
        }
    }

    if ($toolResults !== []) {
        $runner->pushMessages(
            ['role' => 'assistant', 'content' => $message->content],
            ['role' => 'user', 'content' => $toolResults],
        );
    }
}
```

An empty `$toolResults` means Claude made no tool call on that turn. Do nothing in that case: skip `pushMessages()` and leave the runner's state untouched so the loop exits. `$searchDocuments` is the tool you passed to the runner.